`BetaManagedAgentsWebFetchURLSourceToolReference` is an object in the Claude Managed Agents beta API. It names one tool inside an "only" or "except" list of a URL source tool filter, the setting that decides which tools' results contribute URLs the `web_fetch` tool may fetch. The object carries two fields. `type` must be the string "tool_reference", and `name` is a string holding the tool's name.

```json
{"type": "tool_reference", "name": "web_search"}
```